Consent dialogs for installing local Model Context Protocol (MCP) servers existed in real clients before a proposal made them a requirement. Cursor supported one for its one-click local MCP server installation, and Visual Studio Code had implemented such dialogs in response to the attack vectors of streamlined setup, such as silent command execution. Both products are cited as clients that addressed the risk in SEP-1024, which was created on 2025-07-22.